**Placing the cursor without clicking in the Claude browser toolset**

Resting the cursor on a page element, or on a point in the viewport, with no click involved is one of the actions in the Claude Messages API browser toolset. The destination can be given either way, as an element reference or as a viewport coordinate, since the `target` field has type `BrowserClickTarget`. This action is named `hover`, and a coordinate input for it reads:

```json
{"target": {"type": "coordinate", "x": 480, "y": 90}}
```